# Code review: detaching a workspace from customer-owned EFS storage

A teammate submitted this Python SDK script. It uses the Claude Platform Admin API to take an Amazon S3 bucket off a workspace that runs Enterprise Frontier Safeguards (EFS, beta). The workspace uses that bucket for Sealed Safety Data and also for Transcripts and Safety Cases.

```python
client = anthropic.Anthropic()

client.beta.organization.workspaces.update(
    "wrkspc_01JwQvzr7rXLA5AGx3HKfFUJ",
    inference_data_privacy={
        "safeguards_storage": {"type": "internal"},
    },
    betas=["efs-2026-10-01"],
)
```

**Comment 1: one field still names the bucket.** A detach sets every storage field that points at the bucket to type `internal`. Here `transcripts_storage` points at it as well, and it can go in the same request.

**Comment 2: review is left off.** Anthropic might refuse a detach that leaves Anthropic Human Review off. Setting `human_review` to type `enabled` switches it on again.

```python
workspace = client.beta.organization.workspaces.update(
    "wrkspc_01JwQvzr7rXLA5AGx3HKfFUJ",
    inference_data_privacy={
        "safeguards_storage": {"type": "internal"},
        "transcripts_storage": {"type": "internal"},
        "human_review": {"type": "enabled"},
    },
    betas=["efs-2026-10-01"],
)
```

**Comment 3: check the organization's policy before running.** If the policy requires customer-owned storage, or requires Anthropic Human Review to be off, the request is refused with `workspace_policy_violation` for a workspace that keeps Sealed Safety Data. The policy has to change before the request is sent.

**Comment 4: state the consequence in the change description.** With `safeguards_storage` set to `internal`, the workspace leaves EFS. The detach is not immediate, so a successful response doesn't mean the switch is complete. After it takes effect, the workspace's new Sealed Safety Data is sent to Anthropic-managed storage. The exception is a workspace that returns to Legacy Zero Data Retention (ZDR).